# Troubleshooting: an Update Workspace request fails

When `POST /v1/organizations/workspaces/{workspace_id}` in the Claude API returns an error, look at `error.details.error_code` in the response body. The endpoint has its own codes there, and it can also return the general HTTP errors that any method can.

**`change_outcome_unknown` (HTTP 503).** Some of the changes may have been saved and others not. Send the same request again to finish the update. Changes that were saved the first time aren't repeated.

**`baa_confirmation_required` (HTTP 400).** The organization has a Business Associate Agreement (BAA), and the BAA does not cover Enterprise Frontier Safeguards. Nothing was changed. Make the change in the Claude Console instead, and confirm that no protected health information (PHI) will be sent to the Workspace.

**`storage_profile_mismatch` (HTTP 400).** The Workspace's storage and its user profile disagree. Either the Workspace and its storage have the same user profile, or both must have none.

**`user_profile_cleared` (HTTP 400).** A user profile was deleted earlier, and that delete removed it from this Workspace. A user profile can't be attached to that Workspace again, so create a new Workspace for the user profile.

The endpoint's other codes, grouped by status:

| HTTP status | `error_code` |
|---|---|
| 400 | `access_transparency_required`, `external_key_validation_failed`, `external_key_validation_timed_out`, `key_profile_mismatch`, `user_profile_not_found`, `workspace_policy_violation` |
| 403 | `sandbox_egress_restricted` |
| 409 | `external_key_changed` |

Because most of these codes share status 400, error handling has to branch on `error_code` to tell them apart.